A mockup for a recruiting firm's access dashboard puts an "Edit access" button on every row. Some rows are Claude add-ons that the company owns, and others were made by individual recruiters who passed them to teammates.

The Plugins API for Claude Enterprise organizations treats those rows as two different resources, so the button fits only the first kind.

Installation settings apply to organization-owned plugins. They can be read, set for the whole organization or one group, and removed, through paths under `/v1/organizations/plugins/{plugin_id}/installation_settings`.

Shares describe who a member has shared their own plugin with. This resource is read-only and has a single endpoint:

```http
GET /v1/organizations/plugins/{plugin_id}/shares
```

It accepts an Enterprise Admin API key with the `read:plugins` scope. No `POST` or `DELETE` exists for shares, so the developer shows the recruiters' rows as a plain list and keeps the button for company-owned plugins.